`tools=[browser]` gives the SDK tool runner your driver instance for Claude's beta browser toolset. TypeScript writes it as `tools: [browser]` in `client.beta.messages.toolRunner`. Anthropic's example also turns on early start, which lets a call begin before the response ends, by combining `stream=True` with `run_tools_eagerly=True` (TypeScript: `stream: true`, `runToolsEagerly: true`). In this Python code, `browser` is an instance of your driver class.

```python
runner = client.beta.messages.tool_runner(
    model="claude-opus-5-6",
    max_tokens=1024,
    tools=[browser],
    messages=[{"role": "user", "content": "Open example.com"}],
    stream=True,
    run_tools_eagerly=True,
)
```